`IMeetingVideoController` is a cross-platform controller under `IMeetingService` in the Zoom Windows Meeting SDK, obtained with `GetMeetingVideoController()`. The Zoom plugin's singleton hierarchy guide, in Anthropic's knowledge-work-plugins repository, shows three Level 3 helpers below it, all of them leaves with no further children. `IMeetingCameraHelper` carries no platform restriction in the guide. `ISetVideoOrderHelper` and `ICameraController` are both marked as Windows-only.